To spread the load, a satellite-imagery startup downloads very long coding transcripts in slices, a few pages each evening, saving its place between runs. By the third evening the saved place is no longer valid.

On the Compliance API, a `page` cursor from `GET /v1/compliance/apps/sessions/local/{session_id}/messages` (local sessions run on users' machines) expires 24 hours after the walk's first page. The clock starts at that first page, so fetching more pages later doesn't buy extra time.

Plan to finish each session's walk within those 24 hours. When a later run comes back to a session, for example after skipping it because of a 503, send the first request without `page` and read the transcript from the beginning. List page tokens behave differently: past 24 hours they are still accepted, but they can skip sessions.